**"Claude ran out of context on this turn"**

"Claude ran out of context on this turn" tells you that a thread in a Claude Code project filled its context window. A thread is the session Claude started for one task. Read the rest of the message for the next step. If it says the thread continues in a fresh session, the thread carries on by itself. If it doesn't, ask Claude in the project conversation to start a new thread for the remaining work. Projects are in public beta on Pro, Max, Ultra, Team, and Enterprise plans.